# Lecture Notes: Time and Limits in Workflow Runs

**Topic:** Claude Managed Agents (beta). A workflow run is one execution of a program that an agent wrote to run many agents.

**The exits.** A running run ends when the workflow completes, when the agent stops it, when it fails, when its lifetime passes, or when the session is archived. An idle (paused) run can end where it stands, for instance through an agent's stop or an archive.

**The clock.** The lifetime limit is a setting that the agent can choose as it starts the run. Two kinds of waiting use it up: time spent waiting on your client, and time spent paused. A run left idle can therefore end like this:

```json
{"type": "error", "error": {"type": "timeout_error", "message": "..."}}
```

**The hidden pause.** An interrupt makes the clock harder to watch. A pause caused by an interrupt might send no `workflow_run.status_idle`, so your client can believe that a run is working while its lifetime passes in a pause. The resume might be equally silent, with no `workflow_run.status_running`. If the run ends after an interrupt, the agent might not get its turn to read the outcome. Send a `user.message`, or read the `result` on `workflow_run.status_ended` directly.

**Telling limits apart.** The error type shows which kind of limit was crossed:

- Lifetime limit: `timeout_error`.
- Limit on the agents that a workflow starts: `thread_limit_error`.
- The server's other workflow limits: `unknown_error`, which also appears when the server couldn't continue the run, so it doesn't always indicate a limit.

`program_error` stands outside this group. It covers workflow code that failed, a broken workflow rule other than a limit, and a thread that failed or couldn't be created when the workflow let that end the run.